**`effort` and `inference_geo` inside an override are both applied**

`effort` (the effort level) and `inference_geo` (the pin on the geography serving model requests) each take effect when placed in a per-session `model` override in Claude Managed Agents. Since the override replaces the agent's `model` object in full, any value of the agent's that the session should keep has to be written again. For an agent pinned to `"us"`, this override object sets `low` effort and retains the pin:

```json
{"id": "claude-opus-5-6", "effort": "low", "inference_geo": "us"}
```